**We're a small agency with several clients on Amazon and Walmart. My understanding is that Adspirer Retail Media Ads can handle more than one account. Is that so?**

Yes. Adspirer Retail Media Ads, a plugin on the Claude marketplace for Amazon Ads and Walmart Connect, is built for agencies as well as brands. It offers multi-account and multi-marketplace management, so it isn't tied to a single account or marketplace. For agencies, it provides client reporting across the whole book, meaning the full set of clients that the agency manages. Moving from one brand or account to another is done in conversation.